**Grouping Claude models by family without regex**

*My dashboard splits model IDs on hyphens to work out which ones are Opus. It feels fragile. Anything better?*

Use the `line` field in the Claude Models API. It was added on October 1, 2026, and both `GET /v1/models` and `GET /v1/models/{model_id}` return it. The value is the model line that a model belongs to, so Claude Opus 4.5 and Claude Opus 4.6 both report `opus`. Group on that value and you can delete the ID parsing. Your code does need to handle one special case: `line` is `null` for a model that belongs to no line, so give those models a place in your dashboard too.